Desktop scheduled tasks, cloud scheduled tasks and sessions in a self-hosted environment use a default auto-compact window of 1M instead of 400K in Claude Code on current native 1M models (the Fable models, Sonnet 5 and later, Haiku 5.5, Opus 4.7 and later). Claude Code versions before v2.1.334 default to 1M too. For a local Desktop session, check the Code tab's Claude Code version, since it can differ from your terminal's. To compact sooner, update an older version or set a smaller window.